# Oral exam: five prompts on the `--on-work` pattern, with model answers

These prompts test understanding of the `ant` CLI workers for `self_hosted` environments in Claude Managed Agents (beta).

**Describe how to isolate sessions from one another.**
Start `ant beta:worker poll` with `--on-work` pointing to a script. The poller calls the script for each claimed work item, and the script launches a sandbox with `ant beta:worker run` as its entrypoint. Omitting `--on-work` makes the poller run each session and its tools in process.

**Name the ways data reaches the script.**
There are two. Standard input carries the work item as JSON, and environment variables carry the session details.

```bash
#!/bin/bash
work_item="$(cat)"
echo "item $ANTHROPIC_WORK_ID for session $ANTHROPIC_SESSION_ID"
```

**Distinguish the two IDs in that snippet.**
The poller sets both. `ANTHROPIC_WORK_ID` is the claimed work item, and `ANTHROPIC_SESSION_ID` is the session that the item represents.

**A candidate assumes `$ANTHROPIC_WORK_SECRET` is already populated. Respond.**
The assumption is wrong. That variable holds the work item's secret for its session, the poller does not set it, and you have to forward it yourself.

**Tool calls in the sandbox run serially despite this command. Explain.**

```bash
ant beta:worker poll --on-work ./launch.sh --max-concurrent-calls 8
```

With an `--on-work` script, the poller ignores `--max-concurrent-calls`, as it does `--max-idle`. The `run` process therefore keeps the default of `1`, which executes calls one at a time. The flag goes on the command that the script starts:

```bash
ant beta:worker run --max-concurrent-calls 8
```

A value above `1` lets calls run concurrently under the same rules as in the SDK.